The policy-monitor skill in the privacy-legal plugin of anthropics/claude-for-legal checks whether `## Outputs` in the plugin's config CLAUDE.md still contains `[PLACEHOLDER]`. If it does, Claude is told to say that outputs aren't configured yet and to offer a direct-query check, in which the user describes a plan and Claude diffs it against the current privacy policy. Claude also points the user to `/privacy-legal:cold-start-interview`, where supplying the outputs folder path enables the crawl sweep.